**Q: If copies of our Claude API calls are kept under EFS, can my engineers just go read them?**

Only in two situations. With Enterprise Frontier Safeguards (EFS), which is in beta, workspaces configured to retain data may keep copies of API requests and responses, either in Anthropic-managed storage or in your own bucket. Your team can read such a copy when you have connected **Safety Case and Transcript storage**, or when Anthropic has flagged the copy for your review.

Outside those cases, a copy may exist without being readable to your team. Note also that changing workspace or organization settings later leaves the copies already kept in place.